Svetlana saved a new file, `MyComponent.tsx`, in `client/components/custom/` of the email-agent demo from anthropics/claude-agent-sdk-demos. It draws a list of invoices. Her action names the component as `'my_component'`, yet she hasn't written anything that ties that name to her file.

Registration is the step she skipped. In the demo's UI State and Components System, a new custom component is imported into `client/components/custom/ComponentRegistry.ts` and added to the `componentRegistry` object under a string key, beside existing entries such as the Task Board:

```typescript
// client/components/custom/ComponentRegistry.ts
import { MyComponent } from './MyComponent';

const componentRegistry = {
  'my_component': MyComponent,
  'task_board': TaskBoard,
  // ... other components
};
```

With that entry in place, the key `'my_component'` maps to her React component. It is the same string that her action returns as `componentId` when it asks for the component to be rendered.